Health is the section of Claude's connector dashboard that covers errors and latency for a connector published in the Claude connector directory. It displays a health score, error rates and latency, and it includes per-tool error breakdowns, meaning errors are separated out for each tool in the connector. The dashboard that contains this section was announced by Anthropic on June 8, 2026, as a public beta.